Six plans are available to anyone choosing how to pay for Anthropic's AI assistant, and a displayed price may not be the final cost, because applicable tax is left out of it. Anthropic also keeps the right to change prices and plans at its discretion. The assistant is Claude, and the plans named on claude.com are Free, Pro, Max, Ultra, Team and Enterprise.